**Create Skill on Claude Platform on AWS**

On Claude Platform on AWS, the beta Create Skill endpoint is reached at `https://aws-external-anthropic.$AWS_REGION.api.aws/v1/skills`, with the AWS region as part of the host name. The request posts multipart form-data and sends three further headers: a bearer token from `$ANTHROPIC_AWS_API_KEY`, the workspace ID from `$ANTHROPIC_AWS_WORKSPACE_ID` in `anthropic-workspace-id`, and `anthropic-version: 2026-10-21`.

```bash
curl https://aws-external-anthropic.$AWS_REGION.api.aws/v1/skills \
    -H 'Content-Type: multipart/form-data' \
    -H 'anthropic-version: 2026-10-21' \
    -H "Authorization: Bearer $ANTHROPIC_AWS_API_KEY" \
    -H "anthropic-workspace-id: $ANTHROPIC_AWS_WORKSPACE_ID" \
    -F 'files[]=@/path/to/file'
```